**Q: What should my Agent Skill tell Claude to do when its checking script reports an error halfway through a job?**

Tell it to stop, repair and rerun. A script-based validation loop spells out three actions for a failure and then blocks the next step until the check succeeds. In an XML-editing Skill, the wording is:

```markdown
3. If validation fails:
   - Review the error message carefully
   - Fix the issues in the XML
   - Run validation again
4. **Only proceed when validation passes**
```

Timing is the other half of the pattern. Instruct Claude to run the validator immediately after making an edit instead of saving the check for the end of the job. With the check placed right after the change and a gate before the following step, the loop catches errors early.